**List Tests and Fix Test: the two starting skills of the Vanta plugin for Claude**

Claude reaches Vanta's security and compliance platform through the Vanta plugin, which is offered in the Claude plugin marketplace and connects by way of the Vanta MCP server. To start, the plugin comes with two specialized skills, named List Tests and Fix Test. They handle different stages of dealing with failing compliance tests.

| | List Tests | Fix Test |
|---|---|---|
| Purpose | Shows what to tackle first | Remediates a failing test in code |
| What it works on | Failing compliance tests | The user's local code |
| How it works | Prioritizes failures by framework, cloud provider, or status | Writes targeted infrastructure-as-code (IaC) remediation |
| Result | A prioritized view of failures | A pull request, opened when the user is ready |

List Tests is the skill for deciding order. It prioritizes failures along one of three lines, framework, cloud provider, or status, so that a user knows which failure to take on first.

Fix Test is the skill for making the change. Its remediation is written as infrastructure-as-code and is targeted, applied against the code the user has locally. The timing of the pull request follows the user: Fix Test opens it when the user is ready.

The Vanta plugin's listing presents these two as the skills it includes "to start."